**Linked billing: which disconnects trigger an email to the customer?**

Just two. For Linked billing, the Claude API beta in which a customer's Claude organization pays for your app's usage, Anthropic emails the customer's Admin and Billing members about an ended connection in these cases:

1. The customer unlinks your app. This email doesn't name the person who did it.
2. Your back end ends the connection through the API.

Every other ending is silent, including an Admin of your organization unlinking the customer in the Console and the deletion of your app. The same intent can therefore have different results: ending a connection through the API produces an email, while unlinking that customer in the Console doesn't.